**Q: We want to watch call quality in an app built on Zoom's UI Toolkit. Am I right that audio, video and screen sharing each have their own stats subscription?**

Correct. The Zoom Video SDK UI Toolkit monitors connection quality through three statistics methods, one for each kind of media. `subscribeAudioStatisticData()` provides audio quality stats, `subscribeVideoStatisticData()` provides video quality stats, and `subscribeShareStatisticData()` provides share quality stats. All three names end in `StatisticData`, with "Statistic" in the singular. The ui-toolkit skill of the Zoom plugin in Anthropic's knowledge-work-plugins repository lists them, treats quality statistics as an advanced topic, and places subscribing to them in the advanced stage of its learning path.